The GoDaddy plugin for Claude has two uses that its marketplace listing directs at people who are already GoDaddy customers. One is managing an existing storefront, and the other is setting up new mailboxes. The listing presents these separately from the path for newcomers, who can explore domains and services without an account.